**Q: Should my retry script resend every single refusal from a Claude batch to the backup model, or are some not worth it?**

Exclude one category: reasoning extraction. For a refusal in that category, another model isn't the fix, and the request needs a new prompt. When your script collects the Message Batch results that have type `succeeded` and stop reason `refusal`, leave the reasoning extraction refusals out of the list you send to the second model. Set those aside and rewrite their prompts. The remaining refusals can go to another model, either in a second batch or, if there are only a few, as normal Messages API requests.